After reading a few reports, a portfolio manager's assistant wants to reword the analyst's instructions, but he fears ending up with a second, duplicate agent. In the Archil EDGAR demo from anthropics/claude-quickstarts, he edits `agents/edgar-analyst.md` and runs `ant apply` again. The command publishes a new version of the same agent, because `claude-lock.json` remembers which resources the agent and environment files became.

He will not find that lock file committed in the claude-quickstarts repository. The repository ignores `claude-lock.json`, since every reader creates their own resources, and his copy appeared when he first ran `ant apply .`, which records the IDs there. If he moves the demo into a project of his own, the demo's README says to commit the file.